**In spiffe-helper I set the file name to `token` and can't tell which directory it lands in. And is the audience my own service's URL?**

The directory is `cert_dir`, and the audience is Anthropic's, not yours. spiffe-helper fetches a JWT-SVID (SPIRE's signed workload token) from the SPIRE Agent and writes it under `cert_dir`. For Workload Identity Federation with the Claude API, `jwt_audience` is always `https://api.anthropic.com`. A `helper.conf` for this looks like:

```text
agent_address = "/run/spire/sockets/agent.sock"
cert_dir      = "/var/run/secrets/anthropic.com"
daemon_mode   = true

jwt_svids = [{
    jwt_audience       = "https://api.anthropic.com"
    jwt_svid_file_name = "token"
}]
```

With these values the token is at `/var/run/secrets/anthropic.com/token`. The `agent_address` line gives the SPIRE Agent socket, and `daemon_mode = true` spells out what is already the default.